An endpoint manager at a retail chain wants the company's startup program to be mandatory for coding sessions in the desktop app, and reminders asking staff to leave the setting alone aren't a control she can rely on.

Claude Desktop on 3P lets her lock it. The key `claudeCodeProcessWrapperEnabled`, set to `true`, makes Code sessions start through the corporate launcher, the organization's program that starts Claude Code. Users can't change the device's managed profile, so she sets the key there, in the same profile that holds the other app-behavior keys she uses.

If that profile sets any key that isn't an app-behavior key, she must also keep the device on its managed profile. Where the profile sets `bootstrapUrl`, the bootstrap server needs to return `claudeCodeProcessWrapperEnabled` too, because a response without it turns the launcher off.